**Q: I've written plenty of test harnesses, and I'm now grading Python that a model wrote. What's a simple way to confirm the syntax is valid?**

Parse it to an abstract syntax tree with Python's `ast` module. That is how the code grader in the Claude Academy course "Claude with Google Cloud's Vertex AI" validates Python output:

```python
import ast

def validate_python(text):
    try:
        ast.parse(text.strip())
        return 10
    except SyntaxError:
        return 0
```

After stripping whitespace, `ast.parse` tries to build the tree from the generated text. Success returns 10, and a `SyntaxError` returns 0. This score covers syntax only. In the course's evaluation, the question of whether the code does what the task asked belongs to a separate model grader.